**Q: I build in this workspace every day, so can I change its human review setting myself and test right away?**

Only if you're an Organization Admin, and even then the test may need to wait. On Claude Platform, Anthropic Human Review (the setting under which a small Anthropic team can review what automated safety monitoring finds) is configured per workspace on the Data retention page, at platform.claude.com/data-controls/retention, by someone with that role. If you don't hold it, ask an admin to make the change.

After it's made, the new setting can take up to 2 hours to apply. A test run a few minutes later may still reflect the old setting, so leave that window before drawing conclusions.